No change skips the eval in a measured latency search on a Claude API workload, even one whose saving was already estimated cheaply. A number from timing one request, or from the project's logs, covers seconds and nothing about quality. The eval check comes once, in one of two places: a combination, where several changes run switched on together, or the step named "Remove each kept change once". Because log-sized changes aren't crossed into combinations, the combinations are not where those get checked.